Priya runs engineering for a small customer support company, and her agents complain that drafted replies take too long to appear on screen. She likes the model she uses, Claude Opus 4.8, and does not want to switch to a different one just to shorten the wait.

Fast mode addresses this. On May 28, 2026, Anthropic announced in a changelog entry labeled Beta that fast mode supports Claude Opus 4.8. In fast mode, Opus 4.8 runs at 2.5 times its normal speed, so Priya keeps the same model and gets its output sooner.

Two conditions shape her plan. At the time of that announcement, Anthropic described fast mode for Opus 4.8 as a research preview, and said it was available only on the Claude API. Priya's team would therefore need to send those requests through the Claude API.